**Q: I'm new to the commercial-legal plugin in Anthropic's claude-for-legal repo, and the stakeholder-summary skill keeps talking about N and M. What's the arithmetic there?**

A: The two letters belong to the skill's escalation reconciliation, which checks whether everyone a contract review flagged for approval has been sent an escalation. N is the number of approvers that the upstream review memo named, with each person counted once. M is the number of drafts that exist from `escalation-flagger`, the skill that routes a finding to an approver. The difference, N − M, is the number of escalations that have not been routed. As an illustration, a review that names five approvers with only one draft in the folder leaves 5 − 1 = 4 escalations unrouted.